**Friction Versus Hard Barriers in Anthropic's "Design for Breach" Advice**

"Design for breach" is one of the recommendations in Anthropic's guidance "Preparing your security program for AI-accelerated offense." Its premise is that attackers will try to get a foothold somewhere, and that defenders must limit what can be reached from it. Anthropic compares two kinds of mitigation.

| | Friction | Hard barrier |
|---|---|---|
| Source of value | It makes an attack tedious | It holds even when the attacker has unlimited patience |
| Examples given | Extra pivot hops, rate limits, non-standard ports, SMS-based MFA (multi-factor authentication) | Hardware-bound credentials, expiring tokens, network paths that do not exist |
| Anthropic's assessment | Much less effective against an adversary that can grind through tedious steps | Favored by its recommendations |

Two recommendations show how hard barriers apply to authentication.

**Access tied to hardware.** Production systems and sensitive internal tools should be reachable only from managed employee devices with attested hardware identity. Anthropic pairs this with phishing-resistant two-factor authentication (2FA), naming FIDO2 or passkeys, whereas SMS-based MFA appears on its list of friction controls. The stated standard is that "stolen credentials alone should never be sufficient to gain access." The rule also covers machines: even calls between production services should be rooted in hardware identity.

**Secrets that expire.** Static API keys, embedded credentials, and shared service-account passwords are long-lived secrets, and Anthropic places them among the first things an attacker with model-assisted code analysis will find. The recommended replacement is a short-lived, narrowly scoped token issued by an identity provider. To begin, an organization can move its single most widely shared credential into a managed secrets store, which every major cloud offers, and rotate it. Anthropic calls this a useful forcing function for the remaining secrets.